**Running Claude Code's main thread as a specific agent**

To have the main thread of Claude Code take on one agent's system prompt, tool restrictions and model, a user configures the setting called `agent`. When a different agent is wanted for just the current session, the configured value can be overridden from the command line with `--agent`. Both the setting and the flag date from Claude Code version 2.0.59.